Five-day tasks shrinking to one or two days is an internal result recorded in an Anthropic customer case study, which says the shorter turnaround let the team iterate rapidly using Claude's feedback. The figure was reported by product managers and designers on the development team at Solvely, the company behind a Claude-powered AI learning platform for students.